**Q: My resume call was refused after it had started replaying the unfinished text. I figured the charge would depend on the type of refusal, or be nothing. Which is it?**

Neither. With Resumable Messages, the Claude API beta feature for continuing a paused turn, timing is what matters here. The incomplete block is the block of output left unfinished when the turn stopped. If the resuming request is refused after the API has begun to replay that block, you pay for the request's input and for any new output.

The rates that apply are those for a refusal partway through the response, and they apply whatever the refusal category. Include such refused requests when you total the cost of a turn.